**OAuth scopes on an `ant` profile**

The `ant` command-line tool for the Claude API stores login credentials in profiles. Each profile has a set of OAuth scopes, which are the permissions its access tokens carry. The set is requested when you log in, through the `--scope` flag of `ant auth login`, and it persists on the profile afterwards. The `scope` value is also a config key that `ant profile set` can edit, but an edit has no effect until you run `ant auth login` again for that profile.

Privileged scopes are absent from the default set. The main example is `org:admin`, which covers the organization-administration endpoints. Asking for it does not guarantee it: the server grants a privileged scope only when your role in the organization actually has it.

There are two ways to request `org:admin`, and they produce different tokens:

```sh
# Adds org:admin to the scopes a login already requests (ant 1.39.0 or later)
ant auth login --profile admin --admin --base-url https://api.anthropic.com

# Replaces the scopes and asks for org:admin alone
ant auth login --profile admin --scope "org:admin"
```

The `--admin` form is additive, so other commands continue to work on that profile. The exception is a profile that already stores `org:admin` as its only scope. The `--base-url` flag in the first command keeps the login away from any proxy or gateway named in `ANTHROPIC_BASE_URL`.

The `--scope "org:admin"` form discards the usual scopes. A token holding only `org:admin` cannot call Claude. To check the result of either login, run `ant auth status`, which shows what the active token carries.